A chief operating officer at a mid-sized fund wants to try AI agents somewhere in the firm but is unsure which department would be a sensible fit. She worries about handing over work that nobody can check.

Anthropic's guide "The AI Investment Firm" points her to middle-office operations. The guide gives three reasons that operations work suits agents: it is high-volume, it is rule-bound, and teams already measure it.

The guide also describes how the labor is divided. Agents investigate breaks, meaning mismatches found when positions, trades and cash are reconciled, and they watch shared inboxes. The operations team directs the agents' work. For the COO, this means her existing staff would stay in charge of what the agents do, while the agents take on break investigation and mailbox monitoring.